# How a model call identifies who it is for

Model calls from a self-hosted Claude Managed Agents server can be labeled at several levels, from the whole deployment down to one call.

The broadest label is `metadata.user_id`. It is sent when the provider is `anthropic`, `foundry`, or `gateway` with `format: anthropic-messages`. It holds one identifier for every call, taken from `inference.metadata.user_id` (`CMA_INFERENCE__METADATA__USER_ID`) and printed in the startup log. If the setting is absent, the server sends `cma-server`. Because one value covers all calls, it can't separate one person's usage from another's. It also can't be disabled, and a provider or proxy that rejects it causes every model call to fail.

Finer labels come from `inference.headers`, a map of headers added to each model call. A header's value is either fixed text in quotes or a reference of the form `{ from: <source> }`:

```yaml
inference:
  headers:
    X-Deployment: "research"
    X-Session: { from: session_id }
    X-Agent: { from: agent_id }
    X-Person: { from: creator_subject }
    X-Person-Issuer: { from: creator_issuer }
```

Quotes matter: an unquoted `true` or `0042` isn't text to YAML, and the server won't start.

`session_id` names the session, and `agent_id` names the session's agent, including on a subagent's calls. `request_id` and `environment_id` name the model call and the session's environment.

The two creator sources describe the person. `creator_subject` is the single sign-on subject of the session's creator, and `creator_issuer` is the `issuer_url` of that creator's identity provider. For the server API key they read `server` and `cma`. They exist for metering at your own model gateway and aren't for granting access. Calls to an inference provider's own hostname omit them. Since a subject can be an email address, the gateway should remove both headers before forwarding.